**Am I right that Client Signals in Zocks picks up things like a client retiring or inheriting money?**

Yes. Client Signals is a feature of Zocks, the AI assistant for financial advisors, that detects life events from every client conversation. The examples Zocks gives in its Claude Marketplace listing are inheritances, job changes, and retirements. When Client Signals detects one of these events, it flags it for outreach. The stated aim is to catch life events before clients leave, or in the listing's words, "so no household goes quiet unnoticed."